A developer building an inbox helper for a bookkeeping firm stores each suggested task as a single line of text. When a bookkeeper accepts one, the code has to parse the invoice number back out of the sentence, and it often guesses wrong.

The email-agent demo in the claude-agent-sdk-demos repository avoids this with structured action instances, which are templates that the agent fills in during chat. The conceptual TypeScript example in its Actions Specification (v2) separates the button text from the pre-filled `params` that go to the handler:

```typescript
{
  instanceId: "act_abc123",
  templateId: "send_payment_reminder_acme",
  label: "Send payment reminder to ACME Corp for Invoice #2024-001",
  description: "Invoice #2024-001 ($5,000) is 15 days past due",
  params: {
    invoiceNumber: "INV-2024-001",
    amount: "$5,000",
    dueDate: "December 15, 2024",
    daysPastDue: 15
  },
  style: "primary",
  sessionId: "session_xyz",
  createdAt: "2025-01-06T10:30:00Z"
}
```

`templateId` names the template to run, and `instanceId` identifies this particular offer.